**Questions and answers: Airwallex reminders in invoice-chase**

Invoice-chase is the overdue-invoice skill in Anthropic's small-business plugin. The answers below describe its instructions to Claude for invoices held in Airwallex.

**Why does an Airwallex invoice number not appear in the ledger?**
Airwallex generates its own numbers, styled like `INV-XXXX-0002`. The ledger invoice number is stored in each invoice's `metadata`, so that field is matched first.

**What if `metadata` is absent?**
Subscription-generated invoices often lack it. Claude then uses `retrieve_billing_customer` to resolve `billing_customer_id` and matches on customer, amount and due date together.

**Which number goes in the reminder?**
The ledger number, because that is what the customer's copy shows. Airwallex's own number is never presented as the invoice number.

**Can Airwallex send the reminder?**
No. An Airwallex invoice has no send-reminder or notify tool. The reminder goes out through the owner's mail connector or is returned as copy.

**Which link does the customer get?**
The pay link is `hosted_url`, which exists only when `collection_method` is `CHARGE_ON_CHECKOUT`. An invoice marked `OUT_OF_BAND` may offer just `pdf_url`; Claude links that and informs the owner that payment will come by bank transfer.

**Why not use `shopper_email` on `create_payment_link`?**
That option emails the link from Airwallex. The skill excludes it because a reminder is the owner's message and should come in the owner's voice from the owner's mailbox.

**Are the tool names fixed?**
Airwallex advises taking names from the connected server's tool list instead of assuming them. On first use Claude confirms that `list_billing_invoices`, `retrieve_billing_customer` and `create_payment_link` exist by name, and adapts if the production server uses other names.